**Q: What kinds of `value` must my `form_input` handler support for Claude's browser use tool? Only strings, I assume.**

Three types: `string`, `number`, and `boolean`. The `form_input` member of `browser_toolset_20260801` on the Claude API sets a form element's value directly. Checkboxes use a `boolean`. For a select, `value` may be either the option's value or the text it displays, so a handler should match on both. The element is identified by `target: RefTarget`, a reference such as `ref_2` from a `read_page` or `find` result, not a coordinate. An optional `tab_id` picks the tab and defaults to the active one. Your application applies the change in its own browser and answers with a `text` block.